An editor who signs off on company documents asks what checking happens before brand guidelines reach her desk. In Tribe AI's Brand Voice plugin for Claude Cowork, the guideline-generation skill verifies them before presenting, through the quality-assurance agent defined in `agents/quality-assurance.md`.

All major sections must be populated, including Brand Personality and Content Examples if the sources support them. There must be at least 3 voice attributes with evidence, a "We Are / We Are Not" table (attributes paired with their counters) of 4+ rows, and a tone matrix covering at least 3 contexts.

The check also looks for confidence scores assigned per section, source attribution for all extracted elements, no exposed PII (personally identifiable information), and recommendations on open questions. A draft with a three-row table or a two-context matrix would fall short of these minimums.